`client.beta.agents.create` is the Python and TypeScript SDK method (`client.Beta.Agents.New` in Go) behind CreateAgent, `POST /v1/agents`, in the Claude Managed Agents beta. It stores an agent, which is a saved agent configuration. This call comes before anything else in a flow, because a session requires an agent that already exists. Only after it succeeds can CreateSession (`POST /v1/sessions`) create a session, for example by passing the agent's ID as `agent="agent_abc123"`, which uses the latest version. Both endpoints need the `anthropic-beta: managed-agents-2026-04-01` header, which the SDK adds automatically.